Phishing-resistant multi-factor authentication is one thing a company may be asked to promise in the Verification Portal, and timely handling of Anthropic's alerts is another: a response within 48 hours and a report back within 7 days. If the scope of any item is unclear, ask Anthropic support or your account team before accepting the terms. These commitments are among the program requirements for Enterprise Frontier Safeguards, in beta on Claude Platform.